A developer at a game studio attaches a level-design plugin to his agent in the middle of a session. He only wanted the plugin loaded, yet the MCP server packaged with it, which supplies external tools, connected as well.

That is the default in the TypeScript Agent SDK. When he passes a folder to `reloadPlugins()` through the `addPlugins` option, Claude Code connects each added plugin's MCP servers along with loading the plugin. To prevent the connection, he sets `skipMcpDiscovery` on that folder's entry in the `addPlugins` list. The setting belongs to the individual entry, so if he adds two folders and sets it on one, the other folder's MCP servers still connect. The `addPlugins` option requires Agent SDK v0.3.301 or later together with Claude Code v2.1.301 or later, and each entry's `path` has to be absolute.